**Q: How do I make a new Claude API Workspace use our own encryption key, and can I swap in a different key afterward?**

Pass `external_key_id` in the Create Workspace request (`POST /v1/organizations/workspaces`, beta organization API). Its value is the ID of a customer-managed encryption key (CMEK) configuration, which you create with the External Keys API. When the field is set, data stored for that Workspace is encrypted with the referenced key. CMEK must be enabled for your organization before you can set it.

```json
{
  "name": "Production",
  "external_key_id": "<your key configuration ID>"
}
```

Swapping is not possible. The field is write-once: after a key is attached to a Workspace, it cannot be detached or replaced. Check that the ID is the right one before you send the request.